Keeping Model Context Protocol (MCP) implementations interoperable, scalable, reliable and easy to operate, whether they are deployed locally or remotely, depends on how transport bindings and the adjacent protocol architecture change over time. A transport binding covers matters such as framing, delivery and connection lifecycle. The body chartered to evolve these bindings and that architecture is the MCP Transports Working Group, whose group type is Working Group.